Imagine a planner-plus-executor team that costs less than a Claude app's old configuration at a similar eval score. Beating the old configuration is not enough, because a single model at a different effort setting may deliver that saving for free. The team has to be compared with the model and effort combinations already measured in Step 2 of the eval-driven cost-reduction search. That benchmark is the model×effort frontier, and every multi-model topology candidate must beat it.